Skipping the `server/discover` probe carries a risk for a Model Context Protocol (MCP) stdio client that speaks only modern (per-request-metadata) versions under specification 2026-07-28. Certain legacy servers never check whether the `initialize` handshake came first. Rather than rejecting the client's request, such a server would process it under legacy semantics when the method is era-ambiguous, as `tools/call` is.